**We run `claude-sonnet-5-5` and `claude-mythos-5-1`, with `claude-fable-5` in testing. Does fallback credit cover them, and is there a flag to set?**

All three are supported. Fallback credit, which bills a retry on another model at cache read prices when the retry sends the refusal's token, is in beta on the Claude API behind the header `fallback-credit-2026-07-01`. In the Python SDK, pass `betas=["fallback-credit-2026-07-01"]` to `client.beta.messages.create`.

The ten supported models, by family:

- Opus: `claude-opus-5-6`, `claude-opus-5-5`, `claude-opus-5`
- Sonnet: `claude-sonnet-5-6`, `claude-sonnet-5-5`
- Fable: `claude-fable-5-2`, `claude-fable-5-1`, `claude-fable-5`
- Mythos: `claude-mythos-5-2`, `claude-mythos-5-1`